**I run IT for a company on Claude Enterprise. My understanding is that model restrictions are all-or-nothing for the whole organization, so I can't give different teams different access. Is that right?**

No, the controls can also be set per role. Model entitlements, a beta feature for Claude Enterprise plans announced on July 1, 2026, let admins apply model controls either to specific roles or to the whole organization. There are two things an admin can control: which models users have access to, and which effort levels they can use. An admin could therefore give one role a different set of models, or a different range of effort levels, from another role, or apply the controls across everyone. The feature was in beta when it was announced.